IDC's engineering team was the first group at IDC Research (IDC) to adopt Claude, according to Anthropic's October 28, 2026 article. Its engineers rebuilt the internal data repository that IDC analysts use for research in three weeks, against an estimate of three months. The article also said that bugs in the code IDC ships had come down significantly since the engineers began using Claude Code for testing.